**Why Claude's design system edits can disappear after Update**

Suppose a user of Claude Desktop on third-party (3P) has Claude adjust a brand color in a design system they added from a folder, then finds the source folder unchanged. That is expected: Claude Desktop keeps its own copy, and Claude's edits go there. The risk comes afterward, because selecting the same folder through **Update** overwrites those edits with what the folder holds. This editing on request needs Claude Desktop 20.10192.0 or later, and users can ask from a chat, a task, or a Code session running on the computer.